**My on-call alert fires whenever Claude's `stop_reason` isn't `end_turn`. A teammate says those aren't failures. Who's right?**

Your teammate is. In the Claude Messages API, `stop_reason` is a field in the body of a successful response. The response contains a message, and the field explains why generation ended normally. Values such as `tool_use`, `max_tokens` or `refusal` mean that your code has a decision to make, but the request itself was processed.

An error is a different event. The request failed to process, the HTTP status is in the 4xx or 5xx range, and the response carries error details. Base the failure alert on HTTP status codes, and read `stop_reason` in your response-handling code.